Technical governance in the Model Context Protocol (MCP) project is a hierarchy of four roles, similar to the structure of Python, PyTorch and other open source projects. Lead Maintainers, also called BDFL (Benevolent Dictator for Life), have final decision authority. Core Maintainers drive overall project direction. Maintainers handle Working Groups, SDKs and other components. Contributors file issues, make pull requests and take part in discussions.